**How to bring an existing email program into Migma**

Migma is an email marketing plugin for Claude. These steps suit a team that already sends email through Klaviyo, Mailchimp or HubSpot.

1. **Establish the brand.** Let Migma read your website. From it, Migma builds your Brand DNA, its name for the set made up of your logo, colors, fonts and tone of voice. Save durable facts as well (products, offers, policies) so that new emails start from them.

2. **Connect your platform.** Link Klaviyo, Mailchimp or HubSpot, and bring over your recent emails and your audience. Migma learns from the emails that already work for you and writes new ones in that style for the same people. If you hold HTML emails from some other place, import those too.

3. **Use the safeguards.** Migma's deliverability checks help keep messages out of spam. Its consent and unsubscribe tools help you follow email laws such as CAN-SPAM and GDPR.

4. **Review before anything leaves.** Migma sends nothing until you approve. Check five things: the audience, the recipient count, the sender, the subject and the final preview.

5. **Pick the route out.** Send from Migma itself, or push the finished emails straight to Klaviyo, Mailchimp or HubSpot. The plugin's tools include an export for each platform, `migma_export_klaviyo`, `migma_export_mailchimp` and `migma_export_hubspot`, along with `migma_export_html` and `migma_export_pdf`. Tools for campaigns and content include `migma_create_campaign`, `migma_cancel_campaign`, `migma_archive_campaign`, `migma_edit_email` and `migma_add_knowledge_base`.